**I assumed choosing our bucket under "Sealed Safety Data storage" also delivers Safety Cases to us. Was I wrong?**

Yes, a second setting governs that. On the **Enterprise Frontier Safeguards** card (EFS is in beta) of a workspace's **Data retention** page in the Claude Console, **Safety Case and Transcript storage** is separate from **Sealed Safety Data storage**, and the rule depends on your platform.

On Claude Platform on AWS, select your customer-owned bucket under both settings. On Claude Platform, **Safety Case and Transcript storage** is optional, and you can select your bucket there if it can receive Transcripts and Safety Cases. Leaving it without a bucket on Claude Platform has a consequence: your team gets Safety Cases only if your organization has access to the Safety Cases API.